**Getting a Claude Desktop Code session to start inside a WSL distribution**

For a project kept in a WSL distribution, a Claude Desktop Code session under a workspace folder list has a folder requirement and a package requirement. The project has to sit in or below a folder that the list names inside the distribution. Such entries open with `/`, or with `~` to mean the home of the distribution's user, and the list that holds them is `allowedWorkspaceFolders`. As for packages, `bubblewrap` and `socat` are needed in the distribution itself.